**Detecting truncated advisor output**

The advisor tool's text in the beta Claude Messages API can be cut off by either of two limits: the `max_tokens` value on the tool, or the policy cap of the advisor model. An `advisor_result` block shows this with the value `max_tokens`:

```json
{"type": "advisor_result", "text": "...", "stop_reason": "max_tokens"}
```

The field to check is the block's own nullable `stop_reason`, which describes the advisor sub-inference and shares its set of values with the message-level field of that name. `advisor_redacted_result` blocks have this field too.